A session sometimes stops making progress in a video-subtitling pipeline written in Rust. The Claude agent has issued a tool call, and the program only prints events without ever replying to them.

The pipeline uses Claude Managed Agents (beta), and its agent toolset has the default permission policy set to `auto`. In the Rust SDK (the `anthropic` crate), that setting uses types from `anthropic::types::beta::agents`:

```rust
let toolset = BetaManagedAgentsAgentToolset20260401Params::new()
    .default_config(
        BetaManagedAgentsAgentToolsetDefaultConfigParams::new()
            .permission_policy(BetaManagedAgentsPermissionPolicy::auto()),
    );
```

Under the `auto` policy, a tool call can pause for approval, and the application's event-stream loop is what answers it. The developer writes the approval logic, which takes the tool's name and its input and either asks a person or applies the team's own rule. When nobody is watching the run, the answer should be to deny. Allowing every paused call is never the right handling.